If everything has to freeze until a reviewer allows or denies a step, a Claude Managed Agents session should be created without async tools: with them enabled, just the call under review would wait and the agent would continue. The same advice applies when a working client is already in place, as it was written for a different way of answering tool calls. Outside such cases, and on a supported model and platform, new sessions and deployments are where async tools are worth turning on.